**Question:** Our developers use short nicknames for servers in their SSH config. I put the nicknames in Claude Desktop's allowlist and connections are still refused. What am I missing?

**Answer:** List the real hostnames that those aliases resolve to. For SSH remote sessions in Claude Desktop on third-party (3P), version 1.40609.0 or later, entries in `sshHostAllowlist` are matched against the `HostName` that the device's `~/.ssh/config` gives for the host the user entered. Claude Desktop matches against the entered host itself only when that configuration has no entry for it or can't be evaluated. Check the route as well: if a session goes through jump hosts, those must match an allowlist entry too.